**Q: I got the road trip planner quickstart running and want to share it with my team. It already sets a session cookie, so I can just put it on a public URL, right?**

No. The road trip planner (`managed-agents/roadtrip-planner` in the anthropics/claude-quickstarts repository) has no user accounts. Its cookie ties one browser to one Claude Managed Agents session and does nothing more, so its README tells you to run it on localhost.

The demo does ship with three protections: a check that each session ID belongs to the app, a check that every `/api/*` request comes from the app's own page, and a check of the `model` override against the model picker's list. All three need to stay in any fork. Before exposing the app beyond your machine, put real authentication in front of all four routes.